**Letting members share Claude plugins**

An Owner or Primary Owner on a Claude Team or Enterprise plan can decide whether members pass plugins to one another, using the controls that also govern skills. Person-to-person sharing depends on the Skill sharing toggle. Sharing to a group, an Enterprise option, depends on Share with groups, plus the Share skills with groups capability in the role when custom roles are in use. Whether users can publish to the organization library depends on the Publishing setting. These two toggles and the setting sit at Organization settings > Plugins & skills, on the "Policy" tab.